**Q: A colleague says turning on `refuseOpaqueTunnels` in srt will break git over SSH through the proxy. True?**

Your colleague is right. In the Anthropic Sandbox Runtime (srt), `network.refuseOpaqueTunnels` refuses every tunnel that the `filterRequest` callback cannot see into. That covers an HTTP CONNECT that would not be TLS-terminated, an HTTP CONNECT that carries no TLS, and every SOCKS CONNECT. As a result it stops CONNECT-carried SSH, such as `GIT_SSH_COMMAND`, through the proxy.

The setting also affects HTTPS: it requires `tlsTerminate`, the experimental option under which srt terminates TLS in-process to read requests, to serve HTTPS at all. Refusals are recorded as violations.